**Is a Mythos model an option for requested summaries on Claude Platform on AWS?**

None of the Claude Mythos models appears in this platform's list. An application there that wants Claude to summarize a conversation at a moment it chooses can use Claude Haiku 5.5; Claude Sonnet 4.6, 5, 5.5 or 5.6; Claude Opus 4.6, 4.7, 4.8, 5, 5.5 or 5.6; or Claude Fable 5, 5.1 or 5.2. Access is through the Messages API with the `compact-2026-09-04` beta header, and the beta feature is called on-demand compaction.